The first and last entries of `messages` both matter on the Claude API. The first must have the `user` role, and an `assistant` message in that position gives a 400. On Claude Haiku 5.5, assistant prefill, meaning a closing `assistant` message that starts the reply, also gives a 400. This array is valid at both ends:

```json
{"messages": [{"role": "user", "content": "List the order's items."}]}
```

Code ported from Haiku 4.5 to Claude Haiku 5.5 should finish `messages` with a user turn and use structured outputs in place of the prefill.